**FAQ: does `tool_choice` change what a Claude API request costs?**

*Why would it?* A request that uses `tools` automatically receives a special system prompt that enables tool use. Its size depends on the model and on `tool_choice`, and its tokens are added to the request's normal input and output tokens when the cost is calculated.

*How large is the gap between settings?* With one or more tools provided, `any` and `tool` use a longer prompt than `auto` and `none`:

| Models | `auto`, `none` | `any`, `tool` | Gap |
| --- | --- | --- | --- |
| Claude Opus 5, Haiku 5.5 | 286 | 406 | 120 |
| Claude Sonnet 5 | 354 | 474 | 120 |
| Claude Opus 4.8 | 290 | 410 | 120 |
| Claude Opus 4.7 | 675 | 804 | 129 |
| Claude Opus 4.6, Sonnet 4.6 | 497 | 589 | 92 |
| Claude Opus 4.5, Sonnet 4.5, Haiku 4.5 | 496 | 588 | 92 |
| Claude Opus 4.1, Opus 4, Sonnet 4 | 313 | 315 | 2 |

Claude Opus 4.1, Opus 4, Sonnet 4.5 and Sonnet 4 are retired, with exceptions on some cloud platforms.

*What about the 5.5 and 5.6 Opus and Sonnet models?* Under `auto` or `none`, Claude Opus 5.6 and Claude Sonnet 5.6 add 285 tokens, while Claude Opus 5.5 and Claude Sonnet 5.5 add 286.

*Does `none` remove the prompt?* It does so only when the request provides no `tools`, in which case the addition is 0 tokens. With at least one tool present, `none` costs the same as `auto`.

*My model has no figure here. How do I estimate?* Use token counting. It estimates a request's input tokens with tools included, and it works for models without a listed count.